A quality assurance lead worries that the design her team checked on paper may differ from the software actually running, especially now that AI agents write faster than anyone can review. Datadog's Temper, described in a July 21, 2026 claude.com article about Claude Code, addresses that gap.

In Temper, agents produce specifications instead of application code. The kernel reads each specification, verifies it through four layers of analysis and deploys the running system that the specification describes. The article says that because the specification is both the artifact that gets proved and the artifact that gets executed, there is no drift between what was verified and what is running.

It contrasts this with simply wrapping an agent around a traditional codebase, which treats the matter as a throughput problem and leaves the verification gap open.